A short brief is the starting point when an advertiser needs a full TikTok campaign plan from Claude. From that brief come an objective, an optimisation event, a budget and bid, ad groups with their locations, audiences and placements, and ads with the ad text counted to the limit. PaidSync.ai lists this planning job as tiktok-campaign-build, one of six skills in its plugin TikTok Ads Skills by PaidSync.ai.